Refactoring code, running tests, installing dependencies and creating a migration can all be done by an agent that has no dedicated tool for any of them. The agent works out how to combine basic tools, such as `bash` to run commands and `read` to read files, until the task is complete. Claude Code works this way, and the Claude Academy course on Claude with Google Cloud's Vertex AI points to its lack of specialized tools as an example of keeping an agent's tools abstract.